How much formatting a piece of text needs decides which component a Zoom Team Chat chatbot uses for it. Inline bold, italic or code written in markdown-like marks, as in the example below, goes in `styled_text`. A title, which may carry a `style` object such as `{ "bold": true, "italic": false }` or none at all, goes in `header`. Unformatted content goes in `message`. The Message Card Components Reference of the partner-built Zoom plugin, in Anthropic's knowledge-work-plugins repository, groups these three as its text components.

```javascript
{
  "type": "styled_text",
  "text": "**Bold** *italic* `code`"
}
```